# Worked example: a research service with no tool handlers

A team wants to build a market research service on the Claude API without writing code that executes tool calls. That points to server tools, which run on Anthropic's infrastructure. The team maps each requirement to one of them.

**Requirement 1: find recent news and show where it came from.** The web search tool looks on the web for information past the knowledge cutoff and cites its sources.

**Requirement 2: read a named annual report in full.** The report is a PDF at a known address. Pulling the complete content of specified webpages and PDF documents is the job of the web fetch tool.

**Requirement 3: compute growth rates and produce a file.** The code execution tool handles this by running Python and Bash inside a sandboxed container, where it can analyze data and generate files.

**Requirement 4: use a fast model, with stronger help available.** The advisor tool involves two roles. A faster model, the executor, can consult a higher-intelligence model, the advisor, in the middle of generation.

**Requirement 5: reach a remote MCP server.** MCP stands for Model Context Protocol. The MCP connector links the Messages API to remote MCP servers, so the team does not need a separate MCP client.

**Requirement 6: cope with a very large catalog.** If the number of tools climbs into the thousands, the tool search tool lets Claude discover tools and load them on demand.

One exception matters if the team later adds a client tool, meaning one that its own application runs. Server tool results normally appear directly, unless Claude calls the server tool in the same group of parallel tool calls as a client tool.